An intern at a pottery-supply store is fixing a glaze-advice chatbot that sometimes answers slowly. She can change the code, but her account lacks the Admin permission. Her plan is to wrap each call in a stopwatch function.

OpenTelemetry SDK tracing for Claude is open to her, because it requires no permission. OpenTelemetry is a vendor-neutral standard for recording requests as traces. The setup happens in code: install the Anthropic SDK and register a tracer provider. She then sees Messages API requests and token usage from clients that use the SDK.

The other option, API tracing, is out of reach for now. It requires Admin, whether it runs alone or alongside SDK tracing. If she later needs something only API tracing records, such as each model run within a request, someone with Admin has to set it up.